**`supports1m` in Claude Desktop on third-party (3P)**

`supports1m: true` on an `inferenceModels` entry, the list of models in the picker of Claude Desktop on third-party (3P), adds a second picker entry for that model. The added entry's name ends in **1M**, and **1M context window** appears beneath it. Set the field only when the deployment accepts 1M-token requests for the model, since requests from the 1M entry otherwise fail at the provider. The alias below is a placeholder:

```json
{
  "inferenceModels": [
    { "name": "my-gateway-alias", "supports1m": true }
  ]
}
```